A team running a chess tutoring site marks three spots in its prompt for reuse: one after the instructions and two further down in the lesson. One day a single character changes between the first and second spots, and the team wants to know which of the three still work.

Those spots are `cache_control` breakpoints, the markers that Claude API prompt caching uses to show where a cacheable prefix ends. For each breakpoint, the cache key is derived from the exact bytes of the rendered prompt up to that point. A one-byte difference at position N invalidates the cache for every breakpoint at a position >= N.

In the tutoring prompt, the second and third breakpoints sit after the changed character, so both are invalidated. The first breakpoint comes before it, and the bytes leading up to it are the same as before.